`client.user_profiles.retrieve` in the Python SDK fetches an end customer's user profile by its `uprof_` ID. A platform offering Enterprise Frontier Safeguards (EFS, in beta) on Claude Models on Google Cloud (Google managed) calls it before sending that customer's requests and reads `programs.efs.status`, spelled `Programs.Efs.Status` in C# and Go. Requests should wait for `active`. With `pending`, the platform looks again later. With `rejected`, EFS isn't usable for that end customer.

```python
client = anthropic.Anthropic()

profile = client.user_profiles.retrieve(profile_id)

print(profile.programs)
```